**If I type a name after `/new-sdk-app`, it won't ask me for the name again, right?**

Right. In the agent-sdk-dev plugin's command for creating a Claude Agent SDK application, when `$ARGUMENTS` is provided, Claude is instructed to use it as the project name and skip the question "What would you like to name your project?" For example:

```bash
/new-sdk-app customer-support-agent
```

Here `customer-support-agent` becomes the project name. A second question can drop out as well, but only on a condition: the agent type question, "What kind of agent are you building?", is skipped if the project name was sufficiently detailed. A name that doesn't make the agent's purpose clear leaves that question in place.